An Owner at a health-software company blocked third-party routing in server-managed settings, yet a backend developer can still launch Claude Code through a cloud provider on his workstation. The rule seems to have no effect.

The key involved is `allowedProviders`, and where it lives matters. Placed only in server-managed settings, it still lets a developer start Claude Code on a cloud provider or a gateway. It must also go into endpoint-managed settings, the managed settings deployed to the computers themselves:

```json
{
  "allowedProviders": ["anthropic"]
}
```

With that value in endpoint-managed settings, Claude Code refuses to start on a cloud provider or a gateway. The enforcement needs Claude Code v2.1.285 or later, which is also the minimum version for the HIPAA configuration on Claude Enterprise. Older versions ignore `allowedProviders` and can still start on those connections.